**Look at how the thread began and what `tools` contains**

Two properties of a message thread predict trouble for late async tool results in the Claude Messages API. If `tools` includes a server tool, a late result sent after a response that ended the turn is expected to fail. If the thread's starting point is a `compaction` block, a late result is expected to fail as well. The failure in both cases is a 404 error whose code is `thread_not_found`.